During a cold week, a heating technician working for a Chameleon customer in Munich has questions about heating zones and meters in one building. He wonders whether the Claude plugin his firm picked reaches that level of detail, and he has not yet linked it to anything.

The plugin is Chameleon Control, and its skill named `control` addresses both concerns. That skill describes how to answer questions about Chameleon projects, buildings, apartments, controllers, heating zones and meters using the Chameleon Control connector, so zones and meters are within its scope. It also covers how to connect that connector, the step he is missing. He should keep in mind that the plugin is read-only, so it answers questions without changing settings, and that it is for Chameleon customers in the European Union.